The `tres-erp-rule-suggestions` skill in the TRES Finance plugin sums up one lesson as "Tags are activities". It states that classification activities, which are system-assigned (INTERNAL TRANSFER and STAKING REWARDS are examples), and custom activity labels are interchangeable in the Tres Finance rule engine. Claude is therefore told to always merge both into a single "TAGS" list and never to present them as separate categories.